**"Less is more" in prompting Anthropic's buying agent**

"Less is more" is the maxim that Anthropic's buying agent team found to work best after experimenting with prompts of varying length, complexity and structure. Carl Johnson, a sales development leader at Anthropic, explained it on September 30, 2026 with his view that models at that time could understand complex, nuanced goals and work backwards from them. In practice, the team got out of Claude's way by giving it the knowledge and context that it needed, such as what seat-based pricing covers or when billing cycles run.